A drone-mapping firm's report writer runs on Claude Platform on AWS. The security team hands the developer a key from another AWS account, and he signs in with a role that can only view it. Attaching the key to the workspace fails.

Two requirements of customer-managed encryption keys (CMEK) are unmet. One concerns the key, which must be:

- enabled
- single-Region
- in the same AWS account and region as the workspace

The other concerns the person attaching it. The principal he is signed in as needs `kms:DescribeKey`, `kms:Encrypt` and `kms:Decrypt` on the key, and lacking any of them causes the failure.

He asks for a key in the workspace's own account and region, plus those three permissions. Since Claude Platform on AWS has no **Verify** step, attaching is where he learns whether both fixes worked.